# Configuration review: a Windows update policy for Claude Desktop

An administrator submitted these values for a Windows machine policy in a third-party (3P) Claude Desktop deployment, with the stated goal of giving users more time before updates land.

| Key | Proposed value |
|---|---|
| `autoUpdaterEnforcementHours` | 96 |
| `releaseChannel` | `staggered` |

**`autoUpdaterEnforcementHours` at 96: change requested.** The key takes 1 to 72 hours, so 96 is rejected. It also can't serve the goal. Its job is to shorten the 72-hour window after which Claude Desktop enforces a restart to install a downloaded update. It doesn't delay an update, and updates usually install before the window closes.

Lowering the value to 72 would not be neutral either. Setting the key makes the enforced restart happen the moment the window ends, with no wait for a pause in user activity, though the restart still holds while Claude is working on a task or the update server gives no answer. It also removes the wait of up to 12 hours that an automatic update otherwise makes on a Low Data or metered network. For this goal, drop the key.

**`releaseChannel` at `staggered`: right tool, two checks.** This value moves devices off the default `stable` channel, where each release is taken as it rolls out, onto the slower one. First, confirm how the app was installed, since `releaseChannel` has no effect on Microsoft Store installs (or on Linux). Second, confirm the app versions in the fleet. Versions from before `releaseChannel` existed may reject a Windows or Linux machine policy that names the key and then turn off local settings.